Some admins leave a Conditional Access sign-in frequency policy unchanged because they want members to reconnect Microsoft 365 in Claude periodically. A member who gets that reconnect prompt from Claude's Microsoft 365 connector can prepare the browser first. They can either sign out of their Microsoft account in the browser and then reconnect, or carry out the reconnection in a private browsing window.